**Q: Once a deviation has been logged, what does Anthropic's clinical-trial-protocol skill say the team should actually do about it? And does it touch the statistics at all?**

Four management activities are described in the skill, which lives in the anthropics/healthcare repository. Root cause analysis investigates why the deviation happened. Corrective action is implemented to prevent it from recurring. Preventive action identifies and addresses potential deviations before they occur. Trend monitoring tracks deviation rates so that systemic issues can be identified.

There is an effect on analysis too. A major deviation may exclude the participant from the per-protocol (PP) analysis population. The skill's wording is "may exclude," so it does not present exclusion as automatic. All of this belongs to Section 10.10, Protocol Deviations.